The MCP authorization specification describes the OAuth that each MCP server behind a Claude Enterprise MCP tunnel should require. The requirement falls on the servers because the tunnel itself doesn't authenticate to them. Besides requiring OAuth on every server, check whether you also need to set up OAuth sign-in through the tunnel. The specification is at https://modelcontextprotocol.io/specification/2025-11-25/basic/authorization.